Fifteen models are common to the Claude API and Claude Platform on AWS for setups in which one model does the task and another guides it mid-generation. Two are Haiku (Claude Haiku 4.5 and 5.5), four are Sonnet (Claude Sonnet 4.6, 5, 5.5 and 5.6), six are Opus (Claude Opus 4.6, 4.7, 4.8, 5, 5.5 and 5.6) and three are Fable (Claude Fable 5, 5.1 and 5.2). On a given platform, picking Managed Agents or the Messages API leaves the supported models unchanged. This beta feature is the advisor.